**Which list includes subdomains automatically?**

Only one of the two allowlists in Claude Managed Agents (beta) extends a plain entry to subdomains. Write `example.com` on web search or web fetch and `docs.example.com` is matched too, while unrelated domains are not. That list is the tool's `allowed_domains`. Write the same text in the environment's network settings and `docs.example.com` is not matched, because a plain entry there means one exact host. Subdomains need `*.example.com`, a pattern that in turn skips `example.com` itself. This second list, with exact hosts and wildcards, is `allowed_hosts`.